Formative Check, a section of the math teacher plan in the `k12-lesson-differentiation` skill (anthropics/k12-teacher-skills), has two required elements. The first is a mid-lesson checkpoint during work time that names a specific trigger or artifact; "Circulate and observe" does not pass. The second is an exit ticket with explicit sort criteria, stating what a student must produce or demonstrate in this lesson to land in buckets such as Got it, Almost there and Needs re-teaching. Generic bucket labels without lesson-specific criteria do not pass.